Consider an agent built on the Claude API that has a tool for updating order records and another for issuing payments. Both change things outside the conversation, so the application should validate the inputs Claude supplies and require a person's approval before any destructive operation goes ahead. The reason is the way calls get executed under the SDK tool runner (beta): it runs your tool functions by itself as soon as Claude asks for them. Tools that send email belong in the same category.